Staff at a radio station report odd behavior in conversations after a morning-show workspace was removed, though the developer's job never targeted a chat. The job called the Compliance API's Delete project endpoint on a Claude Enterprise project in the new projects experience.

Two kinds of chats are exposed to that call. The first is chats of a classic project (one that bundles chats) that was upgraded. They can continue in sessions in the cloud, the upgrade moves most of the owner's sessions in the project to the new one, and Delete project can delete some of those sessions. The second is chats that the owner opened from a Cowork session that the delete removes. Such a chat can stop taking messages, and it shouldn't be counted on to remain.

The delete response names neither kind, so export the owner's chats beforehand.